**Worked example: capping an order at the end of the AC season**

The inventory-planner skill in Anthropic's Small Business plugin treats a season's end date as the one that does the damage. Sizing 60 days of stock at the busy rate, six weeks before the busy period ends, buys a month of stock for demand that will not happen. That stock then sits on the shelf until next year at the old cost.

So when an owner names an end date, Claude is told to cap the order at the days left in the season:

```
days_left       = season_end_date − expected_arrival_date
target_uncapped = (60 + lead_time_days) × sizing_velocity
target_capped   = days_left × sizing_velocity
```

Here `sizing_velocity` is the sales rate used to size the order.

In the skill's illustration, a shop owner named Ray says the AC season winds down at the end of August, 47 days after the order lands. At 7.0/day with 20 on hand, the capped need is 309 units, or 8 cases at USD 1,184. Uncapped, the order would have been 11 cases at USD 1,628, and the extra three cases would sit until next May. The cap is never silent: Claude shows both figures and says which one is being ordered.

Ray may override the cap. A filter keeps fine and only rises in price, so it can be worth carrying over, while for other items a slow off-season tail is where cash gets stuck. A few days of stock past the end date is also acceptable when the owner asks for it, provided it is stated. Had the season ended before the stock could land, the instruction would be to order nothing, say so plainly, and add the item to next season's watch list with a decide-by date.